Lucía, an accountant, asks in the IT help channel for access to a reporting tool. Claude Tag replies in her thread and asks which team the access is for. She steps into a meeting, and her colleague Ben, who is following the thread, knows the answer. He hesitates, unsure whether he has to type @Claude first or whether only Lucía's reply will count.

Neither is the case. In a thread where Claude Tag has responded, anyone in the thread can answer Claude without tagging it again. Ben simply writes "It's for the payroll team" as a normal reply. If the request then needs the owner's approval and the ticketing tool is connected to the channel with write access, Claude files it under its own name and assigns it to the owner.